**Which tools let Claude check its own interface changes?**

Three options are helpful for verifying UI work: the computer use tool, the browser use tool, and a browser automation MCP server. Any of them gives Claude a way to check the interface it has been building.

The need grows with the length of the job. On a short task, a person can look at each result and respond. As an autonomous task gets longer, Claude has to verify correctness without continuous human feedback, so verification tools become part of the setup. For work that spans multiple context windows and includes a user interface, plan to give Claude one of these tools.